**Helper telemetry tags in Anthropic's Python SDK**

Telemetry matches on helper tags by name, which is why contributors to `anthropics/anthropic-sdk-python` must leave existing tags as they are. Any tag that is added is written in lowercase with hyphens. When several layers of headers meet, CLAUDE.md directs contributors to `merge_headers`, since it appends helper tags where an overwrite would replace them. A value is produced by calling `helper_header("<tag>")`, whose Literal type `StainlessHelperHeaderValue` the other SDKs share, and the header that carries it is `x-stainless-helper`.